**A colleague warned me that strict mode and tool search fight each other, with a grammar rebuild on every discovered tool. True for `claude-sonnet-5-5`?**

Not for that model. On Claude 5.5 and earlier models, a group that includes `claude-sonnet-5-5`, the Claude API builds the strict mode grammar from the full list of tools. Tools marked `defer_loading: true`, which load into context only when Claude finds them through tool search, are part of that full list because you send every definition on every request. Combining `defer_loading` with strict mode therefore doesn't make the API recompile the grammar.

Mind the model condition: this behavior is stated for Claude 5.5 and earlier, so don't assume that it carries over to a later model such as `claude-opus-5-6`.